**Q: A colleague told me that earnings updates following Anthropic's earnings-analysis skill are supposed to run 8 to 12 pages. True? And does the first page have rules?**

Your colleague is right. The format checklist in the skill's best-practices guide (earnings-reviewer plugin, GitHub repository anthropics/financial-services) sets the report at 8-12 pages, "not shorter, not longer". Page 1 does have its own requirements. It uses an earnings summary format and carries "EARNINGS UPDATE" in the title, not "Initiating Coverage". The title should also be event-driven, meaning it reflects what happened in the quarter, and the checklist's example begins "Strong Q3 Results...".